A podcast network's episode server answers tool calls at one path and serves an old admin page at another, both on the same port. The developer put a login on the tool path only, assuming Claude's connection would open that one address and no more.

A route in an MCP tunnel for Claude Enterprise is wider than that. It points at an internal host and port, and it exposes every path there, not just the MCP endpoint. Once the route exists, the admin page is exposed along with the tools.

Require authentication on each path served from that host and port. The exception is narrow: OAuth metadata, token, and registration endpoints can stay open on the route's port. Any other endpoint that must work without authentication has to move to a port that has no route.